**Reading a PDF chart after the conversation was summarized**

Early in a research task, an AI agent sends Claude a PDF of survey results. Later, the older messages are replaced by a summary, and the agent needs Claude to read a chart in that PDF. The next request must include the PDF once more. The file is gone from the conversation because summaries from server-side compaction, the Claude API beta feature enabled by the `compact-2026-09-04` header, consist of plain text only. Earlier images are dropped in the same way as documents.